**Telling two similar Claude Sonnet 5.6 checklists apart by their conversation step**

Two starting models face the same three additions before Claude Sonnet 5.6: a 128,000-output-token cap on batch requests, `auto` with strict tools in place of forced tool use, and a replacement for any rejected advisor, with advice now encrypted. A fourth item identifies each model. If it says that stored conversations replay through the account that produced them, the list belongs to Claude Sonnet 5. If it says that edits to the system prompt or tools go into new conversations, the list belongs to Claude Haiku 5.5.